**Q: My understanding is that Anthropic's IP clause review skill doesn't treat a license surviving termination as automatically wrong. Have I got that right? And does it look at the SOW too?**

That is right. The `/ip-clause-review` skill in the ip-legal plugin of the claude-for-legal repository regards both outcomes as defensible: termination may pull the license back, or a paid-up license may survive it. What Claude is told to check is whether the result matches the parties' intent.

Related documents are covered as well. The skill directs Claude to compare the agreement's IP allocation with any related statement of work (SOW), order form or side letter, and to flag conflicts between them.